`mount_path` on a Claude Managed Agents (beta) file resource is resolved under the session's uploads directory, not under the sandbox's root. A value of `/data.csv` puts the file at `/mnt/session/uploads/data.csv`, and that longer path is where the agent reads it. The Python resource entry below produces exactly that placement:

```python
{"type": "file", "file_id": file.id, "mount_path": "/data.csv"}
# agent reads /mnt/session/uploads/data.csv
```